**My parser assumes one text block per field, and it breaks**

*I prompt `claude-opus-5-6` for "field: value" lines with Claude API citations enabled. Sometimes the name and value land in separate blocks. What's the robust method?*

Rebuild the lines first, because a cited block may hold just a value or an entire line. Walk the `text` blocks in order, break at newlines, and give each block's citations to every line it touches. Then filter and split. In Python, over the response's JSON `content`:

```python
def parse(content, fields):
    lines = [["", []]]
    for block in content:
        if block["type"] != "text":
            continue
        for i, part in enumerate(block["text"].split("\n")):
            if i:
                lines.append(["", []])
            lines[-1][0] += part
            if part:
                lines[-1][1].extend(block.get("citations") or [])
    result = {}
    for text, cites in lines:
        if ":" not in text:
            continue
        name, value = (s.strip() for s in text.split(":", 1))
        if name in fields:
            result[name] = (value, cites)
    return result
```

Lines without a colon and unrequested names, such as a closing note, are dropped. Afterward, confirm that each field has a value and a citation.